The application for the Claude Team plan for scientists, Anthropic's promotional offer for verified research groups, asks for two things: the applicant confirms their institutional affiliation and tells Anthropic briefly about their research. Anthropic says that most applications are reviewed within 5-7 business days. An applicant who is approved receives an email and can add seats right away.